**Q: How many runs stand behind each pass rate in Anthropic's tau2-bench retail `hillclimb` results? Are they all equally solid?**

They aren't equal. Both searches, run September 6, 2026 with the Claude API skill's `hillclimb` configuration-search command, divided the retail domain's 114 tasks into 57 search tasks and 57 held-out tasks. The search never read the held-out half.

Run counts depended on the figure:

- Starting points and the confirmed configuration: the mean of three held-out runs.
- Steps that were kept: judged on two runs only.
- Other candidates: one or two runs.

The first search started from Claude Opus 5 and the second from Claude Sonnet 5, so a step's score in either one rests on fewer runs than its starting score.